**If some Airtree staff already liked Claude Code, why didn't the firm just give it to everybody?**

The terminal was the obstacle. According to Jackie Vullinghs, a Partner at the venture capital firm Airtree, a few employees got hooked on Claude Code over the winter break. They saw dramatic improvements in productivity by creating Skills to automate routine tasks and to clear to-do items that never got done. Onboarding the whole team to the terminal felt hard, though, and Vullinghs called it a technical barrier the firm needed to remove. Claude Cowork, which brings Claude's agentic capabilities to non-technical knowledge work, came out in January. Vullinghs told Anthropic that its accessible UI made it easy for the team to onboard and reach their "a-ha moment."